**Routing two refusals to different people**

In a rural broadband provider's chat tool, any refused logout posts "bad request" and nobody knows who should act. The developer wants the message to reach the right person.

The beta Claude Enterprise Admin API endpoint `POST /v1/organizations/users/{user_id}/sign_out` returns errors in the standard Claude API shape, with a specific code at `error.details.error_code`. Two 400 responses have named codes. `organization_not_enrolled_in_beta` means the endpoint isn't available to the organization. `cannot_sign_out_primary_owner` means the target is the organization's primary owner, who has to end their own sessions from account settings in claude.ai:

```json
{
  "type": "error",
  "error": {
    "type": "invalid_request_error",
    "message": "...",
    "details": {
      "error_code": "cannot_sign_out_primary_owner"
    }
  },
  "request_id": "req_018EeWyXxfu5pfWkrYcMdjWG"
}
```

The tool can branch on that field, and treat other 400s as a possible missing `anthropic-beta` value or an ID that doesn't start with `user_`.